Finding the name of a file exported from Claude depends on having its file ID. When a `claude_file_exported` activity in the Compliance API feed includes `claude_file_id`, the files endpoint of the Compliance API can resolve it to a name. Exports from a sandbox or from the desktop come without that ID. The activity's own name field will not help, because `filename` is deprecated and has stopped being populated.